**Adding a host for a connector's file uploads and downloads**

A connector in the Claude directory may start using a new host to upload or download files, or stop using an old one. Its author records either change in the developer portal, and hosts go through Anthropic's approval. To get there, the author opens the connector for the remote MCP server in the portal, switches to the Settings tab, and finds the area named File hosts.